A bakery chain's operations lead is writing tickets for an agent that merges nightly sales files from the command line, and so far has one ticket: "connect Claude." The Claude API's bash tool (`bash_20250124`) fits the job, but Claude only decides which command to run. The shell process, the timeout and the safety checks all belong to the application. A minimal implementation breaks into four tickets:

1. **Create a persistent bash session:** one long-lived process in which every command runs.
2. **Process Claude's tool calls:** read each `tool_use` block, the part of the reply that names a command, and run it.
3. **Return the result to Claude:** send the output in a `tool_result` block inside a `user` message.
4. **Implement safety measures:** add validation and restrictions, with a container or virtual machine as the real control.